**A parser that assumed every event was a chat message**

Rafael, a student building a study-notes agent, wrote a stream reader that treats every incoming item as a message with text. It crashes soon after the first message. His agent runs on Claude Managed Agents (beta) on Amazon Bedrock.

The Stream Session Thread Events endpoint sends many kinds of events. Each server-sent event is a `BetaManagedAgentsStreamBedrockSessionThreadEvents`, a union of 39 event types, so any given event is one of those 39. The union includes `BetaManagedAgentsBedrockUserMessageEvent`, `BetaManagedAgentsBedrockUserInterruptEvent` and `BetaManagedAgentsBedrockUserToolConfirmationEvent`.

He rewrites the reader in Python to look at `type` before reading anything else:

```python
def handle(event: dict) -> None:
    if event["type"] == "user.message":
        for block in event["content"]:
            if block["type"] == "text":
                print(block["text"])
    else:
        print("other event:", event["type"])
```

Event types he hasn't handled yet are logged by name rather than breaking the loop.